`doc-schema` is the block for data shapes in html-plan, a plugin in Anthropic's claude-plugins-community repository, and the skill gives two rules for its contents. Notes are written as comments in the schema's own language and run one clause long. The block shows the 5 to 10 members that matter, then closes the list with a comment counting what was left out:

```
// … 14 more
```